**Slack's own IDs for a channel under another workspace**

A value such as `C0456EFGH`, beginning with `C` or `G`, is Slack's identifier for a channel, and a value such as `T0123ABCD`, beginning with `T`, is Slack's identifier for the workspace that channel is in. Anthropic's Terraform provider (public beta) exposes the pair as the Strings `channel_id` and `workspace_id` within a read-only `slack` attribute, which identifies the channel under that other workspace. In the `anthropic_beta_claude_tag_slack_workspace` data source, this attribute belongs to the `slack_grid_channel` member of both `sources.model` and `sources.reply_mode`, the attributes that name where those settings' values come from.

```
data.anthropic_beta_claude_tag_slack_workspace.example.sources.model.slack_grid_channel.slack.channel_id
data.anthropic_beta_claude_tag_slack_workspace.example.sources.reply_mode.slack_grid_channel.slack.workspace_id
```